**My browser agent starts tool calls while Claude's response streams and runs in my own loop. Does that know-how transfer to desktops?**

Largely, yes. The computer toolset class, `BetaAbstractComputerToolset20260801` (beta, Claude Python and TypeScript SDKs), follows the browser toolset's guidance on customizing a driver, handling errors, starting calls during streaming, and running without the tool runner, with some differences in the details. It also accepts `configs`, `confirm`, and `tool_configs` (`toolConfigs` in TypeScript), passed just as you pass them to the browser class.

Three pieces stay behind, because they exist only for browsers: the URL policy, the file policy, and the state report. The computer class has none of these, so any safeguard that you built on them has no counterpart on the desktop class.